Where do the functions that Claude can call come from? On Claude Platform there are two suppliers: the developer, who defines functions for their own needs, and Anthropic, which provides tools such as `web_search`. Offering either kind to Claude is how an application links the model to external tools and APIs. The feature that covers both cases is tool use, which many developers will recognize under its other name, function calling.